**Compaction trigger request: changes there missed the cache**

The request that triggered the first compaction carried an effort switch and an added tool in six Claude Sonnet 5 triage-agent sessions that Anthropic ran on August 25, 2026, with the 5-minute cache. Those sessions cost $0.92 USD each, against $0.75 USD with the changes on the first request after the first compaction. The summarization pass wrote the 81,000-token context to the prompt cache instead of reading it, costing $0.21 USD where the later timing paid $0.04 USD.